**Automatic continue after a usage limit**

Automatic continue lets Claude Code wait in the open session after a usage limit is hit and pick the interrupted task back up shortly after the limit resets. It applies to interactive sessions signed in with a claude.ai subscription. The wait can be started or cancelled, and automatic continue can be turned off. Claude Code versions before v2.1.234 didn't offer this wait.